# How to Set Up and Run a Vendor Risk Review in Claude Cowork

These steps take a vendor's document packet to a scored review memo.

**1. Connect your tools.** Add one connector for every tool you want Claude to use, for example Google Drive or Microsoft 365. You decide the permissions and access.

**2. Decide on Ironclad.** This connector is optional. Connect it if your executed contracts are kept in Ironclad, so that Claude can match the vendor's MSA (master services agreement) and DPA (data processing agreement) to the signed record.

**3. Build a working folder.** Drag these files into a single folder on your machine:

- the vendor's SOC 2 report
- the vendor's security questionnaire responses
- the DPA and MSA
- your company's risk framework

**4. Grant folder access.** In the Claude desktop app, give Claude access to the folder. Claude reads its inputs there and writes the scored memo and the mitigation list back to the same place.

**5. Create a project if reviews recur.** Making a project from the folder keeps your framework, instructions and memory attached.

**6. Send the prompt.**

```
Score this vendor's SOC 2, security questionnaire, DPA, and MSA against our risk framework. Write the review memo with a clear go or no-go and the required mitigations with owners. Cite the source document and section for every finding.
```

When Claude finishes, open the working folder to read the memo and mitigation list.